The Perspective AI connector for Claude, which runs AI-moderated customer interviews, lists nine tools whose names begin with `perspective_`:

```
perspective_await_job
perspective_create
perspective_get
perspective_get_conversation
perspective_get_conversations
perspective_get_embed_options
perspective_get_preview_link
perspective_get_stats
perspective_import_conversation
```

Six of the nine start with `perspective_get`, including a singular and a plural form for conversations. The remaining three are `perspective_create`, `perspective_import_conversation` and `perspective_await_job`.